**I opened Customize > Plugins in claude.ai this morning and got "Skills must be enabled in order to use plugins." I didn't touch anything. What's going on?**

That is the kind of notice members see when their Claude Team or Enterprise organization has turned plugins and skills off for everyone. It appears on **Customize > Plugins**, or on **Plugins** if your sidebar shows that instead, and it tells you that Skills is turned off.

While the switch is off, members in claude.ai can't add or use plugins, and your organization's own skills are off as well. The setting belongs to the organization, so ask an Owner about it. An Owner can turn the switch for plugins and skills back on under **Policy** in **Organization settings**.